**Q: Need something in GoHighLevel that isn't a deal. Which Sales Pipeline for GoHighLevel skill applies?**

The skill is `more-gohighlevel-tools`. In MakeBox's Sales Pipeline for GoHighLevel plugin for Claude, it reads or changes any part of GoHighLevel other than deals, and it shows everything MakeBox can do there. Its description says to use it when no other installed skill fits. The plugin's listing gives an idea of the areas beyond deals that MakeBox tools reach: contacts, conversations, calendars, workflows, invoices, emails, social posts, AI agents and more, with more than 700 actions in the full set of tools.